**Order of operations in claude.ai for a brand-new MCP tunnel?**

Once your Claude Enterprise organization has access to MCP tunnels, an Owner does five things:

1. Under **Organization settings > Tunnels**, click **Create tunnel** and enter a name. The name is permanent.
2. Create a connect token on the tunnel's page.
3. Copy the **Tunnel ID** (it starts with `tnl_`) and the **Domain** (for example, `abc123.tunnel.anthropic.com`).
4. Create a setup token, unless the engineer uses their own certificates.
5. Give the engineer the ID and the domain, and send the tokens through the organization's secrets manager.

Each token is shown once, so copy it at creation. A connect token lets a tunnel client receive any request for the tunnel, and a setup token's holder can add or revoke a certificate authority on it.